An ephemeral artifact, in the Claude Code team's comparison of artifact types, supports one moment, such as a meeting or a review. It is opened by you and a few others at that point in time, its data is a snapshot, and it receives no upkeep. Its life ends when someone has acted on it. Kevin Martin's December 16, 2026 claude.com article lists a meeting brief or page, a rollout timeline, a review brief and a mockup as examples.